A platform architect has trialled several AI coding assistants and keeps hitting the same walls: they stall unless someone prompts them at each step, and they get lost in a repository that mixes languages. She wonders whether other large companies saw this too. Rakuten did, according to Anthropic's customer case study. When Rakuten evaluated existing AI coding tools, it found a consistent problem: most needed constant human guidance and couldn't navigate complex, multi-language codebases. The case study says Claude Code solved both issues and delivered autonomous development at enterprise scale. One illustration it gives is a seven-hour autonomous run in vLLM, a library of 12.5 million lines in multiple programming languages.